**New to agents here. How does a Python agent built with `claude_agent_sdk` talk to things outside itself, like Git or GitHub?**

Through MCP servers. The Model Context Protocol (MCP) is an open-source standard for AI-tool integrations, and connecting a server gives the agent that server's tools. The Claude Cookbook's Observability Agent notebook (September 12, 2025), which calls the package the Claude Code SDK, went in two steps. It started with local Git operations via the Git MCP server, defined as follows, where `git_repo_root` is the path of a valid repository's root:

```python
git_mcp: dict[str, Any] = {
    "git": {
        "command": "uv",
        "args": ["run", "python", "-m", "mcp_server_git", "--repository", git_repo_root],
    }
}
```

It then moved to full GitHub platform integration with the GitHub MCP server, passing that server's definition to `ClaudeAgentOptions` as `mcp_servers=github_mcp`.